The team behind a crossword-clue generator starts agent conversations through Amazon Bedrock and tracks them in a home-made spreadsheet, which has drifted away from reality. They want to ask the platform what exists and clear out old work.

Claude Managed Agents offers session operations for this. A session is the stateful resource in which an agent does its work, and once one exists it can be retrieved, listed, updated, archived or deleted. These operations are in beta and use the beta header `managed-agents-2026-04-01`. The beta covers the Claude API, Amazon Bedrock, Claude Platform on AWS, and Claude Models on Google Cloud (Anthropic managed), so the team's platform is included.

Listing uses `GET /v1/sessions`, which returns paginated results. Reading one session in the Python SDK goes through the `beta` namespace:

```python
retrieved = client.beta.sessions.retrieve(session.id)
print(f"Status: {retrieved.status}")
```